Three microservices at a music-streaming startup were each built in a different era: playlist blurbs on Claude Opus 4.7, artist bios on Claude Opus 4.5 and lyric tagging on Claude Opus 4.1. All send flags that once unlocked preview features, and all are heading to Claude Fable 5.2.

Those flags are beta headers, and the ones to remove depend on the starting model:

- Claude Opus 4.7 or earlier: any context-window beta header.
- Claude Opus 4.5 or earlier: `effort-2025-11-24` and `interleaved-thinking-2025-05-14`.
- Claude Opus 4.1 or earlier: `token-efficient-tools-2025-02-19` and `output-128k-2025-02-19`.

The groups accumulate. The blurb service applies the first line, the bio service the first two and the tagging service all three. Code from Claude Opus 4.5 or earlier also drops `fine-grained-tool-streaming-2025-05-14`, turning on fine-grained streaming for each user-defined tool that needs it.